An agent that drafts a deliverable, checks it against a quality standard, revises it and repeats the cycle until the standard is satisfied needs to be told what the deliverable is and what the standard is. In the Claude Managed Agents beta, a developer supplies both to the session at once: a picture of the finished result and a way to measure how good it is. The self-evaluation and iteration follow from that definition, which the platform calls an outcome.